`user.message` has a specific job for web fetch in Claude Managed Agents (beta header `managed-agents-2026-04-01`) when a session has async tools. It carries a URL into the session in cases where the URL came from a custom tool's result, because such a URL might not count as one that appeared in the session. The order of steps matters. First confirm that the URL is one you expect. Then put it in the `user.message`. This applies when the agent must fetch that URL.